**Q: A colleague told me that if I already have Claude Code, the Agent SDK Development Plugin's commands should just be there. Is that what the docs say?**

That matches the plugin's README. It states that the Agent SDK Development Plugin is included in the Claude Code repository, and its installation instructions have only two points: make sure Claude Code is installed, and the plugin's commands and agents are then automatically available. For this plugin, which creates and verifies Claude Agent SDK applications, that means the `/new-sdk-app` command and the two verifier agents, `agent-sdk-verifier-py` for Python and `agent-sdk-verifier-ts` for TypeScript.